The `matter-workspace` skill in the commercial-legal plugin of Anthropic's claude-for-legal repository sets two safeguards for Claude. First, it says never to read across matters, meaning from one client's workspace into another's, unless `Cross-matter context` is `on` in the practice-level CLAUDE.md. Second, it instructs Claude to show the user what changed and to confirm before writing.